**Python and TypeScript side by side: eager tool-input streaming in the Claude SDKs**

Both Claude SDKs support `eager_input_streaming`, the per-tool setting that streams a user-defined tool's input without server-side buffering. It is ignored on non-streaming requests. The table compares what each language requires.

| Concern | Python | TypeScript |
| --- | --- | --- |
| Enable in the Tool Runner (beta) | `@beta_tool(eager_input_streaming=True)` | Option on `betaZodTool()` or `betaTool()`, `@anthropic-ai/sdk` 0.136.0 and later |
| Helper that validates | `@beta_tool` on a function with typed parameters | `betaZodTool` (Zod) |
| Manual-loop validation | A pydantic model or explicit type checks | `schema.safeParse(block.input)` |
| Unparseable JSON surfaces as | `ValueError` from the stream iterator | Rejection of whatever is awaited at `content_block_stop` |
| What to wrap | The whole `with client.messages.stream(...)` block | The `for await (const event of stream)` loop and `await stream.finalMessage()` together |

TypeScript versions before 0.136.0 add the field by spreading:

```ts
const tool = { ...betaZodTool({...}), eager_input_streaming: true }
```

The validating helpers never call `run` on input that fails the schema. TypeScript `betaTool()` gives no such guarantee, and neither does PHP's `BetaRunnableTool`: each hands `run` the parsed value as it is, so validate inside `run` or keep the option off for that tool.

In a manual loop, a schema failure is handled exactly like invalid JSON. A client with no SDK (raw SSE or cURL) applies a strict `JSON.parse` to the joined fragments and validates afterwards.

The two tool runners behave alike on one point. Each raises the parse error from its iteration, so the loop is wrapped, and because the `tool_use` block never completed there is no `tool_use_id` to answer. The request is sent again.